**Finding out which setup produced a report**

A product manager, Amara, likes the claim summary that came out of one agent run and asks her developer which model and system prompt were behind it. The developer's habit is to dig through old commit history.

When a Managed Agents session on Amazon Bedrock is archived through the beta Archive Session endpoint, the returned session object carries an `agent` field. In Anthropic's example, that field embeds the agent's configuration: `id`, `name`, `description`, `system`, `model`, `mcp_servers`, `multiagent`, `skills`, `tools`, `type` and `version`. The `model` entry is itself an object:

```json
"model": {
  "id": "us.anthropic.claude-sonnet-5-5",
  "effort": {
    "type": "low"
  },
  "inference_geo": "inference_geo",
  "speed": "standard"
}
```

To answer Amara, the developer reads `agent.model.id` for the model, `agent.system` for the system prompt, and `agent.version` for the agent's version number.